**Q: I'm new to this repo and had a thought. For a claude-code-playground entry, I assume it's fine to name-drop an unreleased model in the write-up as long as the demo itself runs on a public one?**

A: No, the rule covers mentions as well as use. The pull request template of Anthropic's anthropics/claude-code-playground repository on GitHub includes a pre-flight checklist, and its first item reads: "Public models only; nothing unreleased is used or mentioned". An entry therefore has to rely on public models, and it can't refer to anything unreleased even in passing. A demo that runs on a public model but talks about an unreleased one would fail that item. The checklist in the template is the short form, and the full version is in `_template/PREFLIGHT.md`.